**Creating and attaching refusal fallback state in Java and Go**

Supplying state to Claude's client-side refusal fallback takes two steps: make the object, then pass it. In Java, `BetaFallbackState.create()` makes it and `RequestOptions.builder().fallbackState(state)` passes it. In Go, the object is a pointer to an empty struct, `&betafallback.BetaFallbackState{}`, and it is handed over with `betafallback.WithBetaFallbackState(state)`. The component that uses it is the beta middleware that retries responses with `stop_reason: "refusal"`, called `BetaRefusalFallbackInterceptor` in Java and `betafallback.BetaRefusalFallbackMiddleware()` in Go.